**Undoing a temporary cap**

During a hackathon, Aisha throttled a workspace. The event is over, and her plan is to look up the organization's number and copy it in by hand.

Clearing the override does the job directly. In the Claude API's Set Workspace Rate Limits endpoint (beta organization API, `POST /v1/organizations/workspaces/{workspace_id}/rate_limits/{rate_limit_id}`), each entry in `limits` has a `value` with two uses. An integer from 0 to 9007199254740991 sets the workspace override for that limiter type. `null` clears the override, and the workspace falls back to the organization limit:

```json
{"limits": [{"type": "input_tokens_per_minute", "value": null}]}
```

Aisha should not send `0` to mean "remove." Zero is a valid integer, so it sets the override to 0 instead of clearing it.